Before approving a hosted agent project, an operations manager needs to write down which parts her team will look after and which parts the vendor will run. ABC Legal, a U.S.-based legal document delivery company, drew that line in its Claude Managed Agents deployment, as described in Anthropic's August 17, 2026 customer story.

Anthropic's managed infrastructure owns everything that makes an agent run: the execution loop, sessions, memory, the console and the models themselves. ABC Legal owns the prompt, the tool list, the trigger logic, the audit trail and the feedback loop on outcomes. The split maps cleanly to how CTO Brandon Fuller wants to run things, since his most critical requirement for a platform was no infrastructure to babysit. The manager could copy the two lists as a starting point, with five items under Anthropic and five under her own team.